Running an action in the Drafts app on macOS is something an AI assistant can do programmatically with the tool `drafts_run_action`. A companion tool, `drafts_list_actions`, covers listing actions. This pair makes up the action tools of Drafts, the Model Context Protocol (MCP) server found in the plugins section of the Claude marketplace, which communicates with the app by way of AppleScript.